`predefined_agents`, the list that both `subagents` and `workflows` carry in a Claude Managed Agents (beta) `multiagent` block, cannot hold the advisor, the model the primary thread consults for guidance. The advisor is configured through its own `advisor` setting instead. While that setting is enabled, the name `anthropic.advisor` is reserved, and placing an agent with that literal name in either list gets the request rejected with a 400 validation error. Advisor models are not offered on Amazon Bedrock.